**Q: I have the ID of one of our organization's Claude API keys. Is there a way to look up details about just that key from code?**

Yes. The Admin API has an endpoint for exactly this, called Retrieve API Key. You give it the ID of one API key in your organization, and it returns information about that single key.

Two conditions apply. First, the request has to be authenticated with an Admin API key, because the endpoint belongs to the Admin API. Second, you get information about the key, not the credential itself: Retrieve API Key never includes the key's secret value in its response, so the lookup lets you inspect a key but will not hand you something you can authenticate with.